Decide at creation time whether a Claude Messages API thread will be summarized automatically, because the settings have to be present from the first request. The create request and each request after it carry the same compaction edit and the same pair of beta headers, and the token threshold cannot drift between calls. Those items are the `compact_20260112` edit (its `trigger` included), `compact-2026-01-12` for threshold compaction, and `message-threads-2026-08-12` for threads. All are fixed fields of the thread.